**Pinegap's watchlist tools**

The Pinegap plugin for Claude has three watchlist tools among the 18 tools shown on its Claude marketplace page. Their names are `watchlist-create`, `watchlist-list` and `watchlist-update`, and they are the last three entries in the alphabetical tool list. Pinegap itself is an AI-powered equity research platform whose listing addresses buy-side equity analysts and portfolio managers.